**Open in**, found under **Fix with Claude Code**, hands a risk detection finding to a coding tool. A finding is one risky act in a session of self-hosted Claude Managed Agents. The control sends a prompt for the fix either to Claude Code in the terminal or to Claude Desktop. That prompt asks Claude Code to confirm the finding, propose the smallest change, and wait for your approval. No prompt exists for fixes that change a memory or pause an agent.